**Per-user Windows rules that a new policy replaces**

Samir, a desktop engineer at a retail chain, deploys Claude Code rules per user through the registry at `HKCU\SOFTWARE\Policies\ClaudeCode`. A guide for Claude Desktop on third-party (3P) now has him add a key, and he plans to create `C:\Program Files\ClaudeCode\managed-settings.json` holding just that key. He assumes the per-user rules will keep working beside it.

They won't. New Claude Code managed settings, the administrator policy for Claude Code, take the place of a per-user policy under `HKCU\SOFTWARE\Policies\ClaudeCode` on Windows. Before deploying, Samir goes through the `HKCU` policy and copies the keys he still needs into the new settings. He then deploys the result to a test machine first and starts a new Code session there to check the policy.